**Pensive for instructors and for students: a comparison**

Pensive, a small education company in North America, uses the Claude Platform to build AI teaching assistants for universities, among them an AI Grader and a 24/7 AI Tutor. Its Claude case study describes benefits on both sides of a course. The student features come with adopting Pensive as the course's official AI Teaching Assistant.

| | Instructors | Students |
|---|---|---|
| Assignments | Static PDFs converted into interactive worksheets | Interactive solving of past exams and assignments with a tutor available 24/7 |
| In class | Classroom analytics with real-time visibility into student progress | Real-time assistance during discussion sections |
| Other features | AI grading, calibration to instructor preferences, customizable AI policies for academic integrity | Lecture note support with cited answers from course materials |
| Reported results | Grading time cut in half; 60x faster feedback cycle (minutes instead of days) | 7% higher midterm scores in large intro CS courses; 5x more questions in discussion sections |

On the instructor side, the gain includes insight as well as time. Co-founder Yoonseok Yang said, "Pensive allows instructors to see each group's activity and where they're getting stuck," and added that this enables targeted intervention exactly where students need assistance. The case study says such visibility helps instructors find struggling students who might otherwise stay silent.

For students, the emphasis falls on availability. "With the AI tutor, they get immediate help instead of waiting for their turn to ask questions of the TA," Yang said.